`ENABLE_RERANK` controls optional reranking in the Claude Cookbook fraud-review agent for Claude Managed Agents and MongoDB Atlas. Reranking reorders the precedents, which are already-decided cases found by hybrid vector and full-text search. The Python notebook builds the `reranker` function only when the flag is set and an `ai_client` also exists. In every other case `reranker` is `None`.

```python
reranker = (
    (lambda q, ds, top_k: rerank(q, ds, client=ai_client, top_k=top_k))
    if (ENABLE_RERANK and ai_client)
    else None
)
```